The `model` field of the final response is worth saving once a client-side refusal retry on the Claude API has produced an answer. Your app stores that value alongside the conversation and sends later turns to the same model. If `claude-haiku-5-5` declined and `claude-sonnet-5-5` replied, subsequent turns go to `claude-sonnet-5-5`. In Python, after the retry loop finishes:

```python
conversation_model = response.model
```

Pass `conversation_model` as the `model` argument on each later `client.messages.create` call for that conversation.